**Q: Can GPL v3 source be delivered as a password-protected archive?**

Section 6 of the GNU GPL v3.0 rules that out. As reproduced for FFmpeg 7.0.2 in THIRD_PARTY_NOTICES.md of the anthropics/skills repository, it says that Corresponding Source conveyed and Installation Information provided under that section "must require no special password or key for unpacking, reading or copying." The format must also be publicly documented, with an implementation available to the public in source code form. Corresponding Source is the source code needed to generate, install, run and modify the object code; Installation Information is what a user needs to install and execute modified versions in a User Product.